"How many GPU hours should we reserve?" a lab manager asks before approving a protein binder project. The binder-gauntlet step catalogue in Anthropic's `anthropics/life-sciences` repository gives typical times for its steps, but they are orders of magnitude tied to one scenario. That scenario is a first run of about thirty designs, chosen from a few hundred candidates of 50–120 residues, against a single domain, on one data-centre GPU with 40 GB of memory or more. The real figures depend on the tool, the build, the GPU and the lengths, so a different card or longer candidates will change them. The catalogue's advice is direct: "Time your own first small batch and plan from that, not from this page." The manager therefore asks the team to run one small batch, note how long it takes, and base the reservation on that measurement.